**The running-simulator limit in Claude Code Desktop**

Claude Code Desktop on macOS has a memory-based limit for its iOS Simulator pane (public beta): about one running simulator per 8 GB of the Mac's memory. The limit determines what Claude does when other parallel sessions are using every running simulator. While the count is below the limit, Claude boots another simulator. A simulator with some iOS services turned off, such as iCloud or push notifications that the app can switch off at boot to save memory, counts as half a simulator.